**Error codes of `advisor_tool_result_error`**

An `advisor_tool_result_error` object has one field besides its type, `error_code`, and signals that the consultation failed. It occupies the `content` of an `advisor_tool_result` block from the Claude API's beta advisor tool. The codes are `max_uses_exceeded`, `prompt_too_long`, `too_many_requests`, `overloaded`, `unavailable`, `execution_time_exceeded` and `model_not_found`. Going over the tool definition's `max_uses` cap on consultations per request produces this content:

```json
{"type": "advisor_tool_result_error", "error_code": "max_uses_exceeded"}
```